`leaveOnPageUnload: true` is an option for `ZoomMtg.init()` in the Zoom Meeting SDK Web that provides automatic cleanup. The troubleshooting guide in the partner-built Zoom plugin (anthropics/knowledge-work-plugins) gives it as the solution for memory leaks, where browser memory grows over time. The guide names three causes of that growth: multiple SDK instances, not cleaning up on unmount, and event listeners not removed.

```javascript
ZoomMtg.init({
  leaveOnPageUnload: true,  // Auto cleanup
});
```